**Single-letter bindings and typing in Claude Code dialogs**

*If I bind a plain letter in Claude Code's keybindings file, I lose the ability to type it when Claude asks me a question and I write my own answer, right? That's why I've avoided it.*

That worry doesn't apply to those fields. A binding on a bare letter, digit or Space leaves you free to type the character in any text field inside a dialog or panel, and the `Other` answer to a question from Claude is one such field. As long as the field has focus, a printable key pressed without Ctrl, Alt or Cmd goes into the field and is not compared with your bindings, unless it completes a chord (a multi-keystroke sequence) already in progress. The main prompt differs: bindings get each key first there.